**Q: Suppose a team keeps training an existing language model on ten years of its own product manuals. What is that called, and what could go wrong?**

That process is fine-tuning: further training of a pretrained language model using additional data. The model begins to represent and mimic the patterns and characteristics of the new dataset, here the manuals. Teams use it to adapt a model to a specific domain, a task, or a writing style. The risk follows from the mimicry. The data has to be considered carefully, and so does its potential impact on the model's performance and biases. For Claude specifically, the Claude API does not currently offer fine-tuning, and interested developers should ask their Anthropic contact.